**Q: How involved were domestic workers in the early days of Ask Aya?**

A: They were involved from the stage of defining the problem, according to Ai-jen Poo, Co-founder and President of the National Domestic Workers Alliance (NDWA). She told Anthropic that NDWA ran a discovery process with a thousand workers to hone in on the problem it wanted to solve, and that at the beginning the organization was not sure the solution would be AI at all. Poo said workers helped shape the questions that were tested, picked the logo and the name, and trained the AI from the beginning. Ask Aya is NDWA's support tool for domestic workers, built on Claude.